`product_surface` identifies the product behind a session in Compliance API responses for Claude Enterprise. On local sessions (users' machines, IDs prefixed `clls_`) it is `cowork`, `claude_code`, `claude_science`, `claude_in_chrome`, or a value that starts with `office_agents`. On remote sessions (the cloud family, IDs prefixed `cse_`) it is `cowork_remote`, `claude_tag`, or `claude_projects`. OpenTelemetry logging for Cowork and Claude Code uses neither these values nor the ID prefixes.